**Software or a person: who registers the CA?**

Either your tunnel software or a member of your team ends up obtaining an MCP tunnel's token and registering its CA certificate. If a person does it and then passes the token and server certificate to the stack as secrets, that is manual mode, which is fully supported. If the stack does it automatically, that is programmatic access, the recommended option. MCP tunnels on Claude Platform are in research preview.